After adding `caching` to an advisor tool definition (beta, Claude API), a developer will want proof that it took effect. The first consultation is the wrong place to look, since it writes the entry that later calls read. From the second consultation on, the advisor model's prompt repeats the prior one with a single segment appended, and the repeated part comes from the cache. Top-level `usage` will not show this, as it covers the executor model only. Open `usage.iterations`, find the entries of type `advisor_message`, and check that `cache_read_input_tokens` is above zero.